Conversation content that never reaches durable storage, sits in memory encrypted with a server-managed key and disappears within 1 hour of its last use can still be rated "No" for both zero data retention (ZDR) and HIPAA readiness on the Claude API. That handling covers the conversation, system prompt and tools held by message threads, the feature a `/v1/messages` request uses when it includes `thread`.